**Is the advisor tool further along on the Claude API than on the cloud platforms?**

*My guess: stable first-party, beta everywhere else.*

The status is the same everywhere that it is supported. The advisor tool, which lets a faster executor model consult a higher-intelligence advisor model mid-generation, runs on three platforms and is in beta on each:

| Platform | Status |
| --- | --- |
| Claude API | beta |
| Claude Platform on AWS | beta |
| Claude Models on Google Cloud (Anthropic managed) | beta |

So the Claude API is in beta for this feature just as the AWS and Google Cloud offerings are. Because the tool is in beta, include the beta header `advisor-tool-2026-03-01` in your requests.